Wei built a Model Context Protocol (MCP) server for his team's inventory data. It answers fine when he tests it from his laptop on the office network, yet adding its address to Claude as a custom connector gets nowhere.

The cause is where the connection starts. For a custom connector added by URL, Claude connects to the remote MCP server from Anthropic's infrastructure, not from Wei's laptop. A server that only his own network can see is out of reach. He needs to make sure Claude can reach it from the public internet on port 443. If opening it up isn't an option, there are other paths: an Enterprise plan organization can check whether an MCP tunnel fits a private-network server, and a firewalled server can allow Anthropic's outbound IP ranges.